A long system prompt can be cached when calling the Claude API from C#. Put the prompt in a `TextBlockParam`, place that block in a `List<TextBlockParam>` assigned to `System`, and give the block a cache marker. Nobody has to type the `"ephemeral"` value for `Type` by hand, because the marker class, `CacheControlEphemeral`, fills it in.

```csharp
var response = await client.Messages.Create(new MessageCreateParams {
    Model = "claude-opus-5-6",
    MaxTokens = 16000,
    System = new List<TextBlockParam> {
        new() { Text = longSystemPrompt, CacheControl = new CacheControlEphemeral() },
    },
    Messages = [new UserMessageParam { Content = "Hello" }],
});
```